Three bench scientists at a biotech startup on a Team plan message their IT administrator in one morning: they can't start Claude Science (beta) in Claude. If Claude Science is available for the organization but hasn't been set up, the fix is the administrator's. She turns it on at the admin settings page, claude.ai/admin-settings/claude-science.

Members have a built-in way to ask for this. Anyone who sees **Request access** at claude.ai/science can select it to ask their admin.

The other possibility is that the organization is still waiting for access, since Claude Science isn't available to some Team and Enterprise organizations yet. In the meantime, the scientists may be able to add their work from the standalone Claude Science app to Claude at claude.ai/move-claude-science, if the administrator allows it.